**Q: I'm new to Etsy and I never know if I've filed my items under the right category, or whether I've filled in those little detail fields like colour. Can a Claude plugin help with that?**

The SEO Optimize Listing for Etsy plugin, found in the Claude marketplace, has a skill for this called `category-and-attributes`. It does two things: it checks whether an Etsy listing sits in the right category, and it fills in the listing's attributes. Attributes are those detail fields you mention, and the skill's description gives colour, occasion and size as examples. The skill is meant to be used when a seller asks about categories, attributes or item details, so a question like yours is what it is intended for.